**Q: If I fire three related requests at one Claude Managed Agents (beta) session without pausing, do I get three disconnected answers?**

The agent processes them in order and responds to all three as one coherent turn. In this TypeScript sketch, `openStream` and `sendMessage` are your own helpers: the first opens the session's SSE stream, and the second sends a `user.message` event.

```ts
const stream = await openStream(sessionId);
await sendMessage(sessionId, "Summarize the README");
await sendMessage(sessionId, "Actually also check the CONTRIBUTING guide");
await sendMessage(sessionId, "And compare the two");
// read `stream` for the combined response
```

Open the stream before sending, since it delivers only events emitted after it opens. The sends work because user events are queued server-side. At `budget_reached` a `user.message` returns 400, and at `requires_action` too, although with async tools a session waiting on you usually accepts it.